**Porting the drop-thinking option from Python to a Java service**

Someone moving a compacting chat backend to Java wants the Claude API to keep discarding thinking blocks that no longer match the history after a threshold compaction summary. The value stays `"drop_block"`, the beta header stays `thinking-binding-controls-2026-08-01`, and the setting still lives with the thinking block binding settings. Only the identifier's casing changes. Java, like PHP, writes `prefixMismatchBehavior`, while C# and Go write `PrefixMismatchBehavior`, and the base name is `prefix_mismatch_behavior`. If the model is Claude Sonnet 5.5 or Claude Haiku 5.5, thinking must be `{"type": "adaptive"}` for it to work.